A co-teacher will be gathering the end-of-class responses in a world history lesson and needs to know how to collect and sort them, while students need only the prompt. In Anthropic's `k12-lesson-plan-creation` skill, the closing task is the exit ticket, and its social studies entry in `lesson.json`, `shared.exit_ticket`, has this shape:

```
{student: <exit-ticket prompt>, teacher?: <collection note>}
```

The `student` part carries the prompt, and the `teacher` part, marked optional by the question mark, carries a note about collection. The sorting guidance is stored separately. The three sort entries, which use standard labels and explicit criteria, form a `cards` block that Claude places in the lesson plan after pulling in the exit ticket; the skill points to `example_lesson.json` for the pattern. The co-teacher should look for those cards in the lesson plan, following the ticket.